**Controlling the iOS Simulator, write-tool approvals and VM disk size in Claude Desktop**

To set the disk size of the workspace VM in Claude Desktop, an administrator supplies an integer at the JSON path `workspace.vmDiskSizeGB`, which MDM deployments call `coworkVmDiskSizeGB`. Whether persistent approvals for write tools are allowed is a boolean at `mcp.writeToolsAlwaysAllowEnabled`, or `mcpWriteToolsAlwaysAllowEnabled` in MDM. Allowing the iOS Simulator is another boolean, found at `codeSurface.iosSimulatorEnabled` and named `iosSimulatorEnabled` in MDM. The JSON paths serve local files and Bootstrap remote configuration, while the MDM names serve plist and registry deployment. Release v19.9903.0 (2026-12-10) introduced all three settings.